**Status says `idle`. Safe to delete the session?**

Not necessarily, if this Claude Managed Agents (beta) session has a workflow run open. A workflow run is the background execution of a multi-agent program that the agent wrote, and a paused one doesn't keep the session `running`, so `idle` can coexist with an open run. In that situation an archive or a delete might return 400 whatever the session's status, and `error.details.error_code` can be `"workflow_run_open"`. The request might also succeed.

Get the runs ended first. Send a `user.message` asking the agent to stop them, or wait for each to end, keeping in mind that a paused run ends by itself only when its lifetime passes. Then send the archive or delete once the session is `idle`.